Champion teams are the groups that pilot Claude Cowork, and Anthropic's deployment guide recommends using two or three of them rather than one. A single team gives one data point, whereas a handful gives enough to separate the pattern from the team. The guide advises choosing teams with a motivated lead who is already experimenting with AI, since they will surface the real use cases faster than a top-down mandate will.